Mechanics give a bicycle repair assistant a manufacturer's support page. The developer wants Claude to follow links found in fetched pages, while search results serve only as background and are never opened.

In the Claude API's web fetch tool, `url_sources` decides where fetchable URLs may come from. The key `user_input` (URLs in user messages) is a plain switch with type `"all"` or `"none"`. The keys `client_tool_results` and `server_tool_results` accept those two values plus an `"only"` or `"except"` filter that names tools. A filter on `server_tool_results` names `web_search` or `web_fetch`.

```json
{
  "tools": [
    { "type": "web_search_20250305", "name": "web_search", "max_uses": 3 },
    {
      "type": "web_fetch_20260318",
      "name": "web_fetch",
      "url_sources": {
        "user_input": { "type": "all" },
        "server_tool_results": {
          "type": "except",
          "tools": [{ "type": "tool_reference", "name": "web_search" }]
        }
      }
    }
  ]
}
```

A URL seen only in search results now returns `url_not_in_prior_context`. The parameter works with `web_fetch_20250910`, `web_fetch_20260209`, `web_fetch_20260309` and `web_fetch_20260318`.